"Please reconnect your account" is the banner that a hotel review-response app shows managers after any authentication failure, and managers are tired of seeing it. The developer wants to know when the banner is actually justified.

The app bills hotels through linked billing (beta, on the Claude API of Claude Platform) and sends requests with each hotel's access token. A 401 `authentication_error` on such a request calls first for a retry with the newest access token or a refresh of the OAuth tokens. Linking the customer again is right only in three cases:

- The hotel's user profile, the app's record of that customer, shows as **Unlinked**.
- The app holds no refresh token for the hotel.
- The refresh returns `invalid_grant`.

The banner should appear only when one of those three conditions is true.